**Q: My Python message helpers for Claude on Bedrock only take strings. How do I make them cope with tool calls?**

Tool use on Amazon Bedrock produces messages made of several content parts, such as text plus a `toolUse` request, so let the helpers accept either form. Check `isinstance(content, str)`: wrap a string in a single text part, and pass a parts list through unchanged.

```python
def add_user_message(messages, content):
    if isinstance(content, str):
        user_message = {"role": "user", "content": [{"text": content}]}
    else:
        user_message = {"role": "user", "content": content}
    messages.append(user_message)

def add_assistant_message(messages, content):
    if isinstance(content, str):
        assistant_message = {"role": "assistant", "content": [{"text": content}]}
    else:
        assistant_message = {"role": "assistant", "content": content}
    messages.append(assistant_message)
```

Plain strings keep working, and Claude's multi-part replies can now be appended to the history as they are.